**Where does `claude_gen_file_id` come from?**

From the chat's messages. In the Claude Compliance API, call `GET /v1/compliance/apps/chats/{claude_chat_id}/messages` for the chat you are looking at, and read the ids at `chat_messages[].generated_files[].id` in the response. Each of those values identifies a file the assistant created via tool use, and it is a string that looks like 'claude_gen_file_abc123'. Put that string into the path of `GET /v1/compliance/apps/chats/generated-files/{claude_gen_file_id}` to retrieve the file's metadata.